A school district's technology coordinator, Ben, wants a Python report showing the projects that staff have in the new projects experience. He currently collects this by emailing department heads. He also maintains a small app that calls the Claude API and maps error codes to friendly messages.

Version 2.17.0 (2026-12-03) of the Anthropic Python SDK is relevant to both jobs. It added the analytics list of projects in the new projects experience, which can feed his report. That list was added as a beta feature. The release also added the `organization_url_fetch_disabled` error code, which Ben adds to his app's mapping so that it gets its own message instead of the generic one. Both additions need version 2.17.0 or later.